A managed IT provider is writing one helpdesk tool for several customers, each with a Claude Enterprise organization and a different company login setup. The developer needs to know which buttons will work for every customer, since some actions fail when the customer's login system is in charge.

Two kinds of Admin API operation work whichever single sign-on mode is in use. Reads, such as looking up a member by email, work regardless. So does signing a member out everywhere, which is in beta:

```
POST /v1/organizations/users/{user_id}/sign_out
```

An Enterprise Admin API key with `read:members` and `write:members` covers the lookup and the sign-out. Invite creation, role updates, and member removals are different, because each returns 400 when the identity provider controls that area. Lookup and sign-out need no check of the single sign-on mode, while those three do.